### One-at-a-time tool calls when Claude is scripting

*Hello! Our shared request template has always included `disable_parallel_tool_use: true`, since our handler was written to deal with a single call per response. I'm now enabling tool calls from Claude's code. Fine to leave the template alone?*

The template needs an edit. `disable_parallel_tool_use: true` is unsupported alongside programmatic tool calling, the Claude API feature where Claude's code in the code execution container (tool version `code_execution_20260120` or later) calls your tools. Leave that setting off the requests that use the feature.

Your handler deserves a look as well. A paused response can hold more than one programmatic `tool_use` block, and you continue by sending a `tool_result` for every pending call together in one user message.